# How to Join a Registration-Required Zoom Webinar from the Web

The Zoom Meeting SDK is not limited to meetings; it joins webinars too. These steps follow the webinars reference in the meeting-sdk skill of the Zoom plugin, found at partner-built/zoom-plugin in Anthropic's knowledge-work-plugins repository.

**Step 1: Register the person.** When the webinar requires registration, the app first POSTs `email`, `first_name` and `last_name` to Zoom's registrants endpoint with a Bearer access token. The `registrant_id` in the response serves as the registrant token.

```javascript
const response = await axios.post(
  `https://api.zoom.us/v2/webinars/${webinarId}/registrants`,
  { email: 'attendee@example.com', first_name: 'John', last_name: 'Doe' },
  { headers: { 'Authorization': `Bearer ${accessToken}` }}
);
const registrantToken = response.data.registrant_id;
```

**Step 2: Create, initialize and join.** On the web, the join call is the same one used for a meeting. The webinar ID goes in `meetingNumber`, `userEmail` is required for registration, and `tk` carries the registrant token.

```javascript
const client = ZoomMtgEmbedded.createClient();

await client.init({
  zoomAppRoot: document.getElementById('meetingSDKElement'),
  language: 'en-US',
});

await client.join({
  sdkKey: SDK_KEY,
  signature: signature,
  meetingNumber: webinarId,
  userName: 'Attendee Name',
  userEmail: 'attendee@example.com',
  passWord: password,
  tk: registrantToken,
});
```

**Step 3: Work out each user's role.** A webinar user is a host, a panelist or an attendee. Listen for `user-updated`, look the user up with `client.getUser(userId)`, and test the host flag first. A user who is neither host nor panelist counts as an attendee.

```javascript
client.on('user-updated', (payload) => {
  const { userId } = payload;
  const user = client.getUser(userId);
  if (user.isHost) {
    console.log('User is host');
  } else if (user.userRole === 'panelist') {
    console.log('User is panelist');
  } else {
    console.log('User is attendee');
  }
});
```